**Event stream or event listing: the companion a webhook client needs**

An open event stream and a listing of the events of `running` sessions are the two ways a webhook-based client can see waiting tool calls in Claude Managed Agents sessions created with async tools. Either one is enough, but one of them is required. With async tools, the agent keeps working while calls run, so the session can stay `running` and the `session.status_idled` webhook might never fire for a call that needs an answer. A client with neither source can miss that call.